**Q: Which keys handle Azure AI Foundry authentication in Claude Desktop on 3P, and can I manage them all from the Admin Console?**

Four managed-configuration keys in the Connection category cover it in Claude Desktop on 3P (third-party):

- `inferenceFoundryApiKey`: Azure AI Foundry API key
- `inferenceFoundryTenantId`: Entra ID tenant ID
- `inferenceFoundryClientId`: Entra ID client ID
- `inferenceFoundryAuthFlow`: Entra ID sign-in flow

Only three of them are marked for Admin Console deployments. The tenant ID, client ID and sign-in flow keys carry the Admin Console badge, which shows that a key also works there. `inferenceFoundryApiKey` has no such badge. The standard routes for a key are an MDM profile, the local configuration file or a bootstrap server, unless a label on that key's entry says otherwise.